**Requests are still succeeding even though we broke access to the EFS bucket hours ago. Can the fix wait?**

Fix it now. You are probably inside a grace period. With Enterprise Frontier Safeguards (EFS, in beta) on Claude Models on Google Cloud (Google managed), an unavailable bucket is tolerated for up to 24 hours, and it could be less. When that period ends, the end customers who use the bucket have their requests to EFS-covered models refused.

A second limit concerns data: any record that can't be written within 72 hours is lost.

Do two things right away. Restore access to the bucket, and let your Anthropic account team know.